An engineer is drawing an architecture diagram for a build-failure triage agent on Claude Managed Agents. The agent runs its tools on the company's own servers and remembers past failures between sessions. His draft places everything, memories included, inside the box marked "our servers."

The diagram needs one correction. With self-hosted sandboxes, tool execution and the sandbox filesystem do stay on infrastructure the company controls. The contents of attached memory stores are different: they remain stored by Anthropic and are copied to the sandbox for the session.

So the accurate drawing puts tool runs and sandbox files on the company side, puts the memory store on Anthropic's side, and adds an arrow for the copy made for each session. Managed Agents also respects the workspace geo configured in the Claude Console, which is the setting that controls where data is stored at rest and where endpoint processing occurs.